ITPM stands for input tokens per minute, OTPM for output tokens per minute, and RPM for requests per minute. These three are the Claude API's per-minute rate limits. Going over just one of them is enough to trigger HTTP 429 (`rate_limit_error`), so staying below the request limit does not protect a caller whose input or output token volume is too high. A 429 from a per-minute limit is retryable.